Open loopback in Anthropic Sandbox Runtime (srt) on Windows (alpha), enabled through `network.allowLocalBinding` and an install with `--allow-loopback`, makes any service listening on the machine's loopback reachable by sandboxed commands. This covers `127.0.0.0/8` and `::1`, over TCP and UDP ports. It does not matter who started the service or when. A local proxy or forwarder that carries traffic off the machine is reachable as well, and srt's domain allowlist does not cover that traffic.